# Runbook: producing the proxy's certificate with a setup token

**Scope.** This runbook covers a Claude Enterprise MCP tunnel on Docker Compose that uses the "Setup token" option. The setup component creates a certificate authority (CA) and a server certificate, and uses an Owner's setup token to add the CA through the tunnel certificate API, which is in beta.

**1. Confirm where the proxy looks.** The reference `config/mcp-proxy.yaml` points at certificate files under `/data`:

```yaml
listen_addr: ":8080"
log_level: info
shutdown_timeout: 30s
local_tunnel_client: true
tls:
  cert_file: /data/tls.crt
  key_file: /data/tls.key
routes:
  search: http://10.0.12.7:9000
upstream:
  allowed_ips:
    - 10.0.0.0/8
```

Check the spelling of any key that you edit, because `local_tunnel_client: true` causes the proxy to refuse unknown keys in this file.

**2. Run setup from the deployment directory.** Paste the token when prompted. The parentheses start a subshell, and `read -rs` takes the token silently.

```bash
(
  printf 'Setup token: '; read -rs API_TOKEN; echo
  export API_TOKEN
  docker compose run --rm -T -e API_TOKEN setup </dev/null
)
```

The CA and the proxy's server certificate land in `data/`. A CA already present there is kept.

**3. Read the end of the log.** The line to look for is `init completed successfully`.

**4. If that line is missing.** Do not delete `data/`. Fix the setup error, then repeat step 2.

**5. After a pass.** Have an Owner revoke the setup token right away. Until it is revoked or expires, whoever holds it can add or revoke a CA on the tunnel, and a running install and its renewals don't need it.